# Review comments on a host's skill loader

The change under review adds support for the MCP Skills extension (`io.modelcontextprotocol/skills`) to a host application. The extension serves Agent Skills, directories with a `SKILL.md` file and supporting files, from MCP servers. A skill entry's manifest records the files, and the host verifies reads against it. The author summarized the loader's behavior as follows:

```text
A. Verify a file once, write it to a folder the model's tools can edit,
   and serve later reads from that folder unchecked.
B. If a digest does not match, treat it as server error -32603 and retry the read.
C. If a supporting file is the SKILL.md of a nested skill, activate that skill.
```

**On A.** Caching verified content on demand is recommended, so the goal is right. The storage is not compliant. A disk cache must either block modification by the model, its tools, and other users while keeping files immutable, or verify the cached bytes on every access. This folder is writable by tools and unchecked, so it does neither. Lock it down or verify each time.

**On B.** A digest mismatch is not a protocol error. Like a size, frontmatter, or manifest mismatch, it is a condition that the host detects itself. The correct handling is to reject the content and refresh the skill entry.

**On C.** Reading a nested skill's `SKILL.md` as supporting content activates neither the skill nor its frontmatter. Activation requires fresh consent from the user, so the loader must ask first and otherwise handle the file as supporting content only.